**Plan limits and usage credits in Claude**

A paid Claude plan (Pro, Max, or Ultra) includes a set amount of usage, measured against limits that refill on a schedule. Most paid plans have two of them: a session limit that resets every five hours and a weekly limit that resets once a week. Verified Ultra accounts have no five-hour limit. Max and Ultra plans carry an additional weekly limit for Fable, tracked separately, which also resets once a week.

Usage credits are a purchased balance that takes over when included usage is gone. If they are enabled, fully using any one of these limits (a five-hour session limit or either weekly limit) moves requests onto pay-as-you-go pricing at standard API rates, and the requests keep working. Paid usage ends in one of two ways: the monthly spend limit is reached, or the balance runs out while auto-reload, the automatic top-up setting, is off. Spending credits has no effect on when the limits reset.

The limits cover more than chat. Claude conversations and Claude Code sessions in the terminal count together toward them, and usage credits apply to both interfaces.

Claude gives warning before the handover, with a notification that appears as the session limit or a weekly limit approaches. The message can still be on screen at the moment of the switch, which makes it look like a cutoff. Provided credits are enabled and funds are available, the next request succeeds and the notification then reads "Now using credits."